**Q: Most of our revenue comes through one sales channel, but it's growing nicely. I assume the growth-pulse skill won't flag that as long as the trend is up?**

That assumption is mistaken. The growth-pulse skill in Anthropic's small-business plugin rates channel concentration, the share of revenue that comes from a single channel, as its own metric. By default it is green when no single channel is above 60% of revenue, yellow when one channel is at 60% to 80%, and red when one channel is above 80%. The skill's thresholds file calls the red level "a fragility flag even when the trend is up." A business earning 85% of revenue from one growing channel would be red on this measure. The cutoffs are defaults meant to be tuned to the owner's actual targets.